Where do customers drop off? Which parts of the marketing are working, and what should be improved next? A marketer using Omnisend can ask Claude these things through Omnisend MCP, by the account of its Claude marketplace listing, which puts it this way: "Ask what’s working, where customers drop off, and what to improve next."